Claude Code's task-tracking tools (`TaskCreate`, `TaskGet`, `TaskUpdate`, `TaskList`, or `TodoWrite` in their place) are provided by default in two cases. The first is when you use Opus 4.7, Sonnet 4.6, Haiku 4.5, or an earlier model. The second is when you work in a background session or a cloud session, on any model. Everywhere else the tools stay off until you opt in, and Claude adds nothing to the task list while it works. A model ID that Claude Code doesn't recognize, such as a custom model name served through an LLM gateway, counts among those other cases.